A small company runs a support-ticket tagger on the Claude API and is moving it off an older model. The developer fears that finding a cheaper setup means paying for every combination of model and effort level.

With an eval in hand, a model × effort cost walk avoids that. Each cell is one model tier at one effort setting. Enter at the highest cost-plausible new-generation tier at low effort, step down a tier when a cell passes the pre-registered quality floor, and raise effort when it fails.

The walk can be short. Replaying a measured migration on an ordinary-workload eval, it reached the eventual winner in two cells: the entry cell passed at low effort, and the tier below also passed at low effort once the prompt was clean. The tagger's own eval may behave differently, so the developer should re-measure there.